The `deleted_at` field in Anthropic's Compliance API is populated on chats that users have deleted in claude.ai. Such chats continue to be listed, but their content is no longer available. Remote sessions, which run in the cloud, are treated differently after deletion: they vanish from the list entirely, and the messages endpoint answers with 404 for them.